Tier 3, the Kubernetes tier of the Claude Cookbook recipe "Hosting your agent", is the option for teams that need to own the infrastructure under a Python Claude Agent SDK agent. It is meant for multi-tenant production, regulated environments, or any deployment that needs full control over networking, isolation and cost. The agent image and the HTTP interface are identical to those of tier 1 (Docker) and tier 2 (Modal). Only the machinery surrounding the container is new.